**`${CLAUDE_PLUGIN_ROOT}` and path rules in Claude Code plugins**

`${CLAUDE_PLUGIN_ROOT}` is the prefix that a Claude Code plugin uses to refer to its files inside hook commands and MCP server configs:

```text
${CLAUDE_PLUGIN_ROOT}/...
```

A second rule covers component paths, which should start with `./`. Plugin validation, run from the shell with `claude plugin validate --strict ./your-plugin`, reports any component path that does not begin that way.